**Putting every tool of an MCP server behind tool search**

To have Claude Code defer an MCP server's entire set of tools behind tool search, use a per-server config setting. Version 2.1.287 changed the setting so that the deferral covers all of that one server's tools, according to Anthropic's changelog for Claude Code. The setting to put on the server is `alwaysLoad: false`.